**Q: Half of our Claude API calls in Python use `.with_streaming_response` and half use `.with_raw_response`. Do both halves need rework for the `anthropic` 1.x upgrade?**

Only the `.with_raw_response` half does. In the 0.x releases of the `anthropic` Python SDK, `.with_raw_response` returned a `LegacyAPIResponse` on both the sync and the async client. In 1.x it returns `APIResponse` on sync clients and `AsyncAPIResponse` on async clients. Those are the same two classes that `.with_streaming_response` already used, so your streaming-response code stays unchanged.

The raw-response call sites need two kinds of edits. `.text` and `.content` become the methods `.text()` and `.read()`, and on async clients the methods that read the body must be awaited.